**Decision guide: what to ask Claude for with the Millentic connector**

Millentic connects webshops, ERPs, CRMs and similar business systems to a company's own data warehouse, and the Millentic connector in the Claude marketplace makes that data available in Claude. What to request depends on the need. The capabilities below are those stated in Millentic's listing.

**A number is needed now.** Ask the question in plain language. According to the listing, Claude locates the right tables, builds and checks the query, and displays a table, pivot or chart in the conversation. The answer is drawn from live data.

**Business logic should be kept in one place.** Ask Claude to create or edit a saved query or a model. Those two resource types serve that purpose in Millentic.

**The same analysis is wanted repeatedly.** Ask for a report, the Millentic resource that delivers recurring analysis.

**Something should run on a schedule.** Ask for a scheduled automation.

**A dashboard or a form is wanted.** Claude can create and edit both as part of the Millentic setup.

**People need a tool to work in.** Describe the app, and Claude builds it as a Millentic Interface, which is Millentic's term for such an internal app. No development team is needed. A stock overview for the warehouse, a supplier portal and an order follow-up tool are the listing's examples of apps to request this way.